Late on a Friday, a developer at a pet-boarding service needs to rerun the installer to fix a misspelled address, but the token from the original installation is no longer valid. He is about to page an administrator for a replacement.

The page may be unnecessary. When a Claude Enterprise MCP tunnel uses a server certificate that the setup component issues, correcting a domain or ID means removing the stored domain and running setup again. That run needs no valid setup token unless you got one for the correct tunnel. With only the domain wrong, the step of getting credentials is skipped, so on Docker Compose he runs this in the deployment directory:

```bash
docker compose run --rm -T setup
```

If setup fails, correct the setup error and repeat the same command. With Argo CD, repeat the sync.